**How to set up the Synapse.org connector, by role**

The Synapse.org connector gives Claude search and retrieval services for biomedical data on Synapse. The setup steps differ for Organization Owners, individual Claude users and Claude Code users.

**Organization Owner on a Team or Enterprise plan**

1. Go to Organization settings > Connectors.
2. Use the Add button to browse all the available connectors.
3. Find Synapse.org in the list and add it for your team.

**Individual Claude user**

1. Open Synapse.org in the connectors directory.
2. Connect it to Claude.
3. Follow the instructions to authenticate with your Synapse.org account.

**Claude Code user**

Claude Code picks up this connector from your Claude account, so the connection in Claude comes first.

1. Connect Synapse.org in Claude with the steps above.
2. Sign in to Claude Code with that same Claude account. If you are signed in with a different one, switch accounts with:

   ```
   /login
   ```

3. Restart Claude Code.
4. Check the result by running:

   ```
   /mcp
   ```

   Synapse.org should be listed in the claude.ai section. When it is missing from view, go to the end of that section and select Show unused connectors.

Two accounts are involved in these steps. The Synapse.org account is the one you authenticate with while connecting in Claude, and the Claude account is the one that must match between Claude and Claude Code.